# Timeline of a road trip planner reset

The road trip planner, a Claude Managed Agents quickstart in `anthropics/claude-quickstarts`, is reset with two scripts run in order:

```bash
./agents/teardown.sh   # archive sessions, both agents, the vault with its credentials, the environment, then remove claude-lock.json
./agents/setup.sh      # provision a fresh copy
```

`claude-lock.json` is the file in which setup records the IDs of the resources it created.

**Teardown meets a running session.** It interrupts the session, waits up to 20 seconds for it to go idle, and archives it.

**Resources are archived.** Sessions, the planner and reviewer agents, the vault along with its credentials, and the environment are all archived. After that the lockfile is removed.

**An archive fails.** Teardown is safe to run again, because an entry remains in `claude-lock.json` only while its archive keeps failing. A session that will not archive also keeps the planner's entry in place, since the next run finds that session by listing with the planner's ID.

**Setup runs.** `./agents/setup.sh` provisions a fresh copy.

**The browser returns.** The app keeps one session per browser in the cookie `roadtrip_planner_session_id`. After a teardown that cookie points at an archived session, and archived sessions cannot take another message. The app creates a new session and the chat resets to an empty trip, which is expected. A 403 from the stream, chat, or stop button means that the cookie names either an archived session or one that this app's planner did not create. Reloading the page fixes it, because `/api/session` issues a fresh session.